**Q: Our account team spends half the day jumping between research tools before calls. Is the Draup for Sales plugin for Claude meant to fix that, and how would we actually use it?**

That is the problem Draup says it addresses. According to Draup's listing in the Claude marketplace, Draup for Sales brings Draup's account and market intelligence into an AI assistant, so that sellers and account teams can research any company "in the flow of work instead of switching between tools." Using it means asking the assistant a question about an account, which is a company being sold to, or about an industry. The listing says the answers are grounded in Draup's proprietary data.